Payment for a flight or hotel stay found through this Claude plugin happens at the airline's or seller's own checkout. A user who decides to buy is shown which sellers currently offer the itinerary or stay and is then passed on to complete the purchase there. The plugin, SlickTrip, neither sells tickets nor collects any payment itself.